One Anthropic SDK client can make Claude Managed Agents (beta) calls that need different beta headers, and the developer does not have to switch settings between them. The SDK decides per call by looking at the namespace. Work on memory stores, done through `client.beta.memory_stores.*`, goes out with `agent-memory-2026-07-22`. Work on agents, environments, sessions, vaults, deployments and deployment runs goes out with `managed-agents-2026-04-01`, under the pattern `client.beta.{agents,environments,sessions,vaults,deployments,deployment_runs}.*`.